**Q: Funny thing happened: a skill showed up as enabled for one of our members and he says he didn't turn it on. How would I find out why?**

The Claude Compliance API records this as `claude_skill_auto_enabled` (the `ClaudeSkillAutoEnabled` object) in the feed at GET `/v1/compliance/activities`. The activity means a skill was switched on for a member automatically, not by that member, and `user_id` names the member.

The cause is in the required `trigger` field. A value of "share" means another member shared an eligible skill with him, either directly or through a group. The only other value is "unspecified".

```
GET /v1/compliance/activities?activity_types[]=claude_skill_auto_enabled
```